**How long should the narrator pause?**

Players of a text adventure game type actions, and the Claude API narrates the outcome. The Python server makes raw HTTP calls, and on an HTTP 429 it shows "try again soon" with no real number behind it.

The response normally supplies that number. On a 429, the `retry-after` header holds the seconds to wait before retrying, which the game can use both for scheduling and for an on-screen countdown:

```python
def seconds_to_wait(headers):
    value = headers.get("retry-after")
    return None if value is None else float(value)
```

The `None` branch matters. A 429 caused by the usage tier's monthly spend cap carries no `retry-after` header, and retries fail until access resumes. On the Messages API, `error.details.error_code` equal to `enforced_spend_limit_reached` confirms that case, and the game should show an unavailable notice instead of a countdown.